**`progressToken` in MCP requests**

`progressToken` is an optional key in the `_meta` of a Model Context Protocol (MCP) 2026-07-28 request. By setting it, the caller requests out-of-band progress notifications for that request, represented by `notifications/progress`. The value is an opaque token, a string or a number, that will be attached to any subsequent notifications. The receiver is not obligated to provide them.

```json
{
  "_meta": {
    "progressToken": "job-42",
    "io.modelcontextprotocol/protocolVersion": "2026-07-28",
    "io.modelcontextprotocol/clientCapabilities": {}
  }
}
```